The output line `Ended instead of moving to the background: plugins' input is held, by a Stop or by the host's limits.` tells a Claude Code mod that its shell command was stopped at its timeout. It appears, together with `isError`, in the resolved result of `$.tool.call` when a foreground Bash or PowerShell command was running as the user interrupted the turn and timed out before their next input (v2.1.304 or later). Keep the call's arguments and repeat it from a `turn.complete` hook once the user has sent input, since nothing reruns it automatically.